Separate agents for coding, research, finance, and marketing, each with its own tools and scaffolding, were the model the industry first adopted, according to Anthropic, which said it once expected agents in different domains to look very different. That changed as models improved. Anthropic came to treat code less as just a use case and more as an interface for almost any digital work, and it now builds general agents instead of one per domain. Its January 22, 2026 Agent Skills article titles this paradigm "code is all you need."